**Asking Claude Cowork for a skill that enforces your brand**

Suppose you want a reusable command that applies your colors, type, spacing and voice to generated content or UI, and declines anything off-brand with a brief explanation. In Claude Cowork, select the folder holding your brand docs and send this request:

```
Turn the brand docs in this folder into a shared skill called /on-brand. The skill should enforce our color tokens, typography, spacing, and voice rules on any content or UI it generates, and refuse off-brand patterns with a short reason.
```

What comes back is a first draft of the shared skill named /on-brand.